**When does someone actually need `roles/claude.admin` in Claude Models on Google Cloud (Anthropic managed)?**

Two situations call for it among the predefined IAM roles. One is opening the Claude Console, which neither `roles/claude.viewer` nor `roles/claude.user` allows. The other is work that needs the permissions checked on your Anthropic organization. Organization-level routes act on that organization as a whole rather than on one workspace, and only `roles/claude.admin` carries those permissions. The role, displayed as Claude Admin, also includes everything `roles/claude.user` allows, such as sending messages and managing workspace resources. Grant it on the Google Cloud project.